**Same config, same archived object: my plan shows a warning, and our CI plan shows an error. Why the difference?**

Check which credential each run uses. Normally, when an object that the Anthropic Terraform provider manages is deleted or archived outside Terraform, the next plan warns that the object is gone and proposes to create it again. That matches what you saw.

There is one exception, and it depends on both the credential and the kind of object. A federation profile or a login that lacks the `org:admin` OAuth scope gets an error instead of the warning for service accounts, workspace service accounts, and federation resources. If CI authenticates that way and the missing object is one of those three kinds, the error is expected.